To have Claude click and type inside a desktop application, a user on a Team or Enterprise plan approves that application and directs Claude to work in it. The feature that makes this possible is called computer use in Claude Code. As of Anthropic's changelog entry of December 4, 2026, it was in beta and reaching eligible organizations on those two plans gradually.